Lena, a nurse who works rotating shifts, has tuned the prompts in Claude that nudge her to pause and the stretches of the day she wants kept calm. She'd like a written copy of those choices and assumes that downloading her account data will capture them.

These are Claude's break reminders and quiet hours, and the Claude data export won't record them: exports don't include break reminder and quiet hours settings. To keep a copy, Lena can open **Settings > Wellbeing** (or **Settings > Time and focus** in the older Settings layout) and write the values down herself. The export, available on the web or in Claude Desktop, does include saved monthly recaps, the usage summaries on Free, Pro, Max, and Ultra plans. Turning the recap off doesn't affect break reminders or quiet hours she has already set.